**Q: If my Claude Managed Agents definition sets only the multiagent type, as below, everything is off until I opt in, right?**

```json
{
  "multiagent": { "type": "multiagent_20261001" }
}
```

No, that block already enables quite a bit. With the `multiagent_20261001` type in multiagent orchestration (beta), both `subagents` and `workflows` are enabled by default. The first lets the agent delegate tasks, and the second lets it write programs that run many agents in the background.

Each of the two also has `inline_agents` enabled. That setting covers agents that the agent or a workflow defines itself. Subagents and workflows can each be turned off if you don't want them. This type is not available on Amazon Bedrock.